The quality-check rule in the CLAUDE.md of Claude Cookbooks (anthropics/claude-cookbooks) tells contributors to run one command before committing:

```bash
make check
```

That target runs a format check plus linting. The repository's pre-commit hooks add their own validation, and they cover two things, the formatting and the structure of notebooks.